**Decision guide: does a task fit Barcode Generator?**

Barcode Generator, a plugin on the Claude marketplace, has a component named barcode-generator whose description states when it should be used: when someone needs a barcode, a QR code, or a sheet of barcode labels to print. The questions below match a task to what the plugin makes.

**Is the job a batch of labels?** Price labels for a shop or a market stall, inventory or asset stickers, and numbered labels are all named as cases for barcode-generator. The plugin starts from a list of products or things and returns printable barcode labels that show names and prices.

**What will the labels be printed on?** The task fits if the answer is Avery sheets, plain paper or a label printer, since those are the three targets the plugin's listing gives.

**Is only one code needed?** A single UPC, EAN or ISBN code is covered, and Barcode Generator produces it as an SVG.

**Is the item something other than a product label?** Three further outputs are available: a Wi-Fi card, a sign with a QR code on it, and a label for a shipping case.

A task that matches any of these answers falls within the plugin's stated uses. Its marketplace address is claude.com/marketplace/plugins/barcode-generator.